Sofia notices that her agent's checklist never reaches the full count. Items that Claude dropped from its plan stay on screen and inflate the total.

Claude removes a todo it no longer needs through a `TaskUpdate` tool call with `status` set to `"deleted"`. A Python Agent SDK todo tracker should pop that task from its dict and redraw. For any other update, it overwrites `status` and `activeForm` (the active label) when they are present and ignores IDs it never recorded. With `task_id` already read from the input and `display_progress` as her redraw method:

```python
if block.input.get("status") == "deleted":
    self.tasks.pop(task_id, None)
    self.display_progress()
    return
task = self.tasks.get(task_id)
if not task:
    return
if block.input.get("status"):
    task["status"] = block.input["status"]
active = block.input.get("activeForm") or block.input.get("active_form")
if active:
    task["activeForm"] = active
self.display_progress()
```

`TaskUpdate` is default on Claude Opus 4.7, Claude Sonnet 4.6, Claude Haiku 4.5 and earlier models, and opt-in on others.